**Restoring the old token in `data/connect-token`**

`data/connect-token` stores the connect token for a Docker Compose install of a Claude Enterprise MCP tunnel. If the second tunnel client fails during a token switch and you can't correct the cause immediately, write the old token back to this file. The command is the one that stored the new token, run from the deployment directory:

```bash
(
  sudo -v && printf 'Connect token: ' && read -rs TOKEN; echo
  [ -n "$TOKEN" ] && printf %s "$TOKEN" |
    sudo install -m 0400 -o 65532 -g 65532 /dev/stdin data/connect-token &&
    sudo ls -l data/connect-token
)
```